Detailed technical work that surfaces during a conversation about the Model Context Protocol (MCP) in finance has a destination: the MCP Working Groups. Helping to send it there is a job for the Facilitators of the Financial Services Interest Group (FSIG). The discussion in the FSIG meeting itself remains free-flowing while they do this routing.